A Python program knows that its Claude API Message Batch has finished when the batch's `processing_status` reads `"ended"`. Because the Message Batches API works asynchronously, the program polls for that value, pausing between checks with something like `time.sleep(60)`. Each fresh status comes from `client.messages.batches.retrieve`, called with the ID of the previously created `message_batch`.

```python
import time
import anthropic

client = anthropic.Anthropic()

while True:
    batch = client.messages.batches.retrieve(message_batch.id)
    if batch.processing_status == "ended":
        break
    print(f"Status: {batch.processing_status}")
    time.sleep(60)

print("Batch complete!")
```